A regulatory affairs manager at a mid-sized biotech company spends her weeks assembling submission documents, and her chief scientist has asked whether comparable organizations are letting people like her team work with advanced AI, or whether that is still reserved for technical staff. She wants a published position to bring back to him.

Anthropic addresses this in its guide "The Enterprise AI Transformation Guide for Life Sciences," a resource on claude.com listed as a 35-minute read. According to the guide, life sciences organizations are putting frontier AI into the hands of their scientists and regulatory teams. Regulatory staff are named alongside scientists as the people receiving these tools. Anthropic also says that the early movers are seeing real gains in how quickly they can work. When she reports back, she can cite both points as Anthropic's claims, noting that the gains described concern speed and apply to early movers.